# Design note: which setting governs which file path in Claude Desktop on 3P

Files move between a device and managed MCP servers (connectors deployed through `managedMcpServers`) by several paths, and a different setting controls each.

**Files that Claude sends from the session's folders.** `mcpFileUploadsEnabled` governs these, along with files that a user attached in a task.

**Files that a server offers for download.** `mcpFileDownloadsEnabled` decides whether Claude may save them. Both keys need Claude Desktop 19.28495.1 or later, apply to `http` servers that support file exchange, and default to off. Code sessions in WSL need 20.24353.0 or later. Code sessions on an SSH host and HIPAA-ready organizations on the Enterprise Admin Console can't use either key.

**Files inside a tool's result.** A Gmail attachment or a Google Drive download can arrive as part of the result itself. The download key doesn't reach this path: Claude saves the file with the key off and raises no separate question. The control is the entry's `toolPolicy`, where the tool can be set to `ask` or `blocked`.

**Files from outside the session's folders.** In 19.56994.0 or later, a Code session on the device can send them. Claude asks about each one unless bypass permissions mode is on. `blockReadsOutsideWorkingDirectories` set to `true` closes this path.

**Files that a user uploads to Drive.** A file's card has a **Google Drive** button. Blocking `create_file` on the Drive server's entry rules that upload out:

```json
{
  "name": "drive",
  "transport": "http",
  "url": "https://drive-gateway.example.corp/mcp",
  "oauth": true,
  "toolPolicy": { "create_file": "blocked" }
}
```